# Decision guide: Team, Enterprise, or Claude Console for the Cyber Verification Program

The Cyber Verification Program (CVP) gives verified security professionals one of three tiers of adjusted cyber safeguards on Claude: Defense Access, Red Team Access, or Specialized Access. The type of Claude organization that applies determines how far access can go and how finely it can be divided.

| Question | Team plan | Claude Enterprise | Claude Console |
| --- | --- | --- | --- |
| Can it go above Defense Access? | No | Yes, by applying | Yes, by applying |
| How is access divided? | It can't be split between users | By role | By workspace |

**If a higher tier may be needed later,** apply as a Claude Console or Claude Enterprise organization. Those organizations can apply to move up from Defense Access, and they keep Defense Access while Anthropic reviews the request. A Team organization stops at Defense Access.

**If only some employees should have access,** choose Enterprise or Console. A Team plan grants CVP to the whole organization.

**If business units need different tiers,** two routes exist. Inside a single organization, assign programs to separate workspaces in Console or separate roles in Enterprise. Across several Claude organizations, submit an application for each one.

**If the organization also serves customers,** a Team plan needs particular care. Access there covers everyone, so it cannot be confined to internal work. A Team organization with CVP access must not serve customers until Anthropic has approved that service or product for external use.